How does a participant's picture get into a particular box on a web page? A front-end designer laying out a grid for a book club's video room needs the answer, and she also needs to remove a picture when someone's camera goes off.

In the Zoom Video SDK for Web, `attachVideo` attaches a user's video and returns an element, which the app then places in the page. `detachVideo` detaches it.

```javascript
const element = await stream.attachVideo(userId, VideoQuality.Video_360P);
container.appendChild(element);

await stream.detachVideo(userId);
```

The first argument identifies the user, and the second, `VideoQuality.Video_360P` here, is the video quality. `VideoQuality` is imported with `import ZoomVideo, { VideoQuality } from '@zoom/videosdk';`. The `stream` is the media stream returned by `client.getMediaStream()` after the session has been joined, and both calls are awaited because they are async.